**Q: Our shared library targets all three AWS routes to Claude. Can it send the beta opt-in the same way everywhere?**

It needs a special case for one of them. Claude Platform on AWS and Amazon Bedrock `bedrock-mantle` both use the `anthropic-beta` header. Amazon Bedrock `bedrock-runtime` uses a field named `anthropic_beta`, with an underscore, in the InvokeModel request body.

What you can opt into also differs. On Claude Platform on AWS, beta features pass through with `anthropic-beta` headers, subject to some feature limitations. On either Bedrock offering you get only the beta features that Amazon Bedrock supports, so the library shouldn't assume that a beta available on Claude Platform on AWS is available on Bedrock.